Priya maintains a small web app on the side and gets about an hour each morning to work on it. She wishes some of the work were already waiting for her review when she sat down, instead of starting only once she types a request.

Routines in Claude Code are aimed at that wish. The description of the Code with Claude session on building a proactive agent workflow says that routines turn Claude Code into "a proactive teammate that reads your repo and opens a PR before you've opened your laptop." A PR is a pull request, a proposed change to a repository. By that account, Claude Code does the reading and opens the pull request first, so Priya's hour could begin with a change to review. The session promises to show one routine built end to end.